**Q: Our gateway validates tokens. What credential will Claude Desktop on 3P present once I set `inferenceFoundryBaseUrl`, and which audience do I allow?**

The gateway receives exactly what Microsoft Foundry would have received, and that depends on the authentication approach you configured. With `inferenceFoundryApiKey`, it gets the API key. With a credential helper, an executable that prints the credential at runtime, it gets the helper's output. With in-app Entra ID sign-in, it gets each user's Entra ID token, which is issued for the Azure Cognitive Services audience. A gateway that validates tokens must therefore accept the Azure Cognitive Services audience. Because the Foundry credential travels with the requests, set this key only to a gateway or proxy that you run.